**Q: We stock our SSH hosts ourselves with `sshHostProgramsPreinstalled`. Do the versions have to match Claude Desktop exactly, or is there slack?**

There is some slack. For third-party deployments, Claude Desktop v19.39161.1 (December 17, 2026) changed `sshHostProgramsPreinstalled` so that when an SSH host lacks the exact versions Claude needs, Claude uses older ones from the folder that you fill.

The fallback has limits for each program:

- **Claude Code:** up to ten versions older than the one needed, but never older than 2.1.347.
- **SSH helper:** from the December 15, 2026 release or later.

Versions outside those ranges don't qualify, so keep the folder stocked with builds recent enough to meet both conditions.